**Signing in through the company identity provider**

Gwen administers internal MCP servers that staff reach through the company's identity provider. She needs the MCP Inspector to connect the same way, and the authorization server expects her client to authenticate with a private key.

Setting `oauth.enterpriseManaged` to `true` in the server's Inspector catalog entry makes it connect through the enterprise IdP (EMA) instead of standard OAuth.

Two further fields are for enterprise-managed entries only. `oauth.clientPrivateKey` holds a PKCS#8 PEM or a private JWK, used for `private_key_jwt` client authentication at the resource authorization server. The Inspector keeps this key in its secret store. `oauth.expectedIssuer` pins the resource authorization server that the client credentials belong to.

None of the three has a default value, so Gwen sets `oauth.enterpriseManaged`, supplies her key and names the issuer. The key and issuer fields don't apply to standard OAuth entries.